**Is there an official sample skill I can look at before writing my first one for a Claude Code plugin?**

Yes. Anthropic's GitHub repository anthropics/claude-plugins-official contains a plugin called example-plugin, and inside it is a skill named example-skill, at version 1.0.0. The file lives at `plugins/example-plugin/skills/example-skill/SKILL.md`. It is a reference template whose purpose is to demonstrate the structure and format of Claude Code plugin skills. A skill, in this template's sense, is contextual guidance that Claude draws on according to the task. The file covers the directory layout of a skill, the frontmatter fields (the YAML block at the top of SKILL.md), how to write a description, content guidelines and best practices.